Rafael, a cloud engineer, wants proof that Claude can sign in to a new IAM role before he attaches any permissions. Claude Tag's AWS role connection has a connectivity check that needs no permissions policy on the role.

He makes sure `sts.amazonaws.com` is under the connection's **Allowed hosts**, starts a new thread in a Slack channel where the connection applies (a personal session such as a direct message won't work), and sends:

```text
@Claude Connectivity check for this channel's AWS connection. Please run exactly:

curl -sS -o /tmp/resp.txt -w '%{http_code}' 'https://sts.amazonaws.com/?Action=GetCallerIdentity&Version=2011-06-15'

and tell me the HTTP status code it prints and, only if it is not 200, the first 200 characters of /tmp/resp.txt.
```

A status of 200 means the sign-in worked. Rafael then removes `sts.amazonaws.com` from the list, because while it is there Claude can send any AWS Security Token Service (STS) request signed with the role's credentials.